mcp-server-fhir, the experimental FHIR server in the `healthcare` plugin from anthropics/healthcare, is pointed at an EHR (electronic health record system) through an `env` block. The user adds it to the `"fhir"` entry in the plugin's `.mcp.json`, setting `FHIR_BASE_URL` to the FHIR R4 base URL and `FHIR_CLIENT_ID` to the organization's SMART client ID:

```jsonc
"fhir": {
  "command": "node",
  "args": ["${CLAUDE_PLUGIN_ROOT}/servers/fhir/src/index.mjs"],
  "env": {
    "FHIR_BASE_URL": "https://<your-fhir-r4-base>",
    "FHIR_CLIENT_ID": "<your-org's-SMART-client-id>"
  }
}
```